**We run Jira Data Center. Can I follow the jira-api endpoint reference from claude-tag-plugins as written?**

Not as written, because that reference, in the jira plugin of Anthropic's claude-tag-plugins repository, targets Jira Cloud. It names four ways in which Server/Data Center differs. The API path is `/rest/api/2/`, where Cloud's platform API is under `/rest/api/3/`. Authentication is Basic auth with username+password, or a PAT sent as `Authorization: Bearer`. The `description` field and comments are plain text in wiki markup, not ADF, the format that the Cloud reference uses for bodies such as worklog comments. Users are identified by `name` instead of the `accountId` used on Cloud.